**How many memory versions fit on one page**

Twenty versions per page is the default maximum when listing a memory store's history with the Claude API. A caller can request as few as 1 or as many as 100. Asking for the text of each version through `view=full` lowers the ceiling to 20, so a request like the following returns no more than 20 versions:

```
GET /v1/memory_stores/{memory_store_id}/memory_versions?view=full&limit=50
```

The page size is set by `limit`, an optional query parameter of the beta List Memory Versions endpoint.